**Q: Could downgrading self-hosted Claude Managed Agents to the previous release bring back an agent identity key that we retired after a leak?**

It can. When you roll back an upgrade, the old release starts from its old values files or Compose directory, and these may hold or name the earlier token-signing key. Inspect them before the rollback. If an earlier key appears, first replace it with the key in use and that key's files.

In that case, also make `published_key_files` match the settings you use now. The old list can return a leaked key to the key set that you publish for receivers. The same check applies to a rollback after a planned key change.